**Am I right that in the Virtual Claude Code Workshop you actually write code and open a PR yourself, rather than just watching?**

Yes. The Virtual Claude Code Workshop, presented by Anthropic with Tenex, is hands-on from the first minute. The goal is to take a ticket all the way to a pull request (PR) within 90 minutes. Attendees work through four steps: they clone the repository, trace the code, build the feature, and open the PR. The codebase is a fintech merchant console that participants haven't seen before. Engineers from both Anthropic and Tenex are on the call to unblock anyone who gets stuck along the way.